A UTC bucket boundary is where Claude Platform's Usage and Cost Analytics API (beta) places each end of a requested range. Both `starting_at` and `ending_at` are rounded down to such a boundary, meaning the edge of a time bucket set by `time_bucket_width`. With no bucket width, they round down to the hour. An end of 14:30 UTC therefore becomes 14:00 in an unbucketed read and midnight in a `1d` read. When two reads will be compared, choose ends that neither read shifts, such as UTC midnight if one of them uses `1d` buckets.